**Q: I use AI daily and get decent output, but my approach is all instinct. Does Anthropic teach a structured method for working with it, including doing so responsibly?**

Claude Academy offers AI Fluency: Framework and foundations for this. It teaches you to collaborate with AI effectively, efficiently, ethically, and safely, so responsible use is among its goals along with getting good results. The structure comes from the 4D framework, named for its four parts: Delegation, Description, Discernment, and Diligence. Within the "Claude for personal use" collection, it appears under "Build your AI fluency."